**Troubleshooting: problems after a user is removed from a Claude Team or Enterprise organization**

**A shared chat link shows "Conversation not found. The requested conversation either doesn't exist or you don't have permission to access it."**
Check whether the person who created the chat is still a member. Once the creator has been removed, the remaining members can't reach that person's chats. Chat snapshots that were shared with the organization are affected too, and their URLs return this message.

**Nobody can open a former colleague's project.**
The project's visibility may have been private. Private projects are closed to other members after the user is removed from the account. The handover is something the departing member does: they adjust the permissions so that everyone in the organization can edit the project, or they invite particular users and give them "Can edit" permissions.

**Artifacts in the organization data export won't open.**
An export doesn't contain copies of a removed user's artifacts. It lists links to them. Two things can explain a failing link. The artifact may be private, in which case you may not be able to open it. Or the user's account has already been permanently deleted, which makes all of the links stop working.

**A user whose account you wanted deleted was provisioned again.**
This can happen in organizations that provision users through SCIM when the person still exists in the identity provider (IdP). Remove the user in the IdP before you contact Anthropic Support with the deletion request.